A team has run a recipe-planning service on Claude Platform for a year. They now plan to bring their own Azure key and assume that attaching it to the old workspace will move everything already stored there under the new key.

That assumption is wrong for customer-managed encryption keys (CMEK) with Azure Key Vault. Existing data stays under Anthropic's key. On Claude Platform, CMEK needs a workspace that retains data, and ideally that workspace is a new one. The recipe team should therefore create a fresh workspace that retains data and use it for the CMEK setup.

If the same company also adopts CMEK on Claude Enterprise, it has a different check to make first. Some Claude Enterprise features turn off or change under CMEK, so the team should learn which ones before starting.